Dependent resources can be lost in an apply that ultimately fails, even though the Anthropic Terraform provider was protecting the resource that they depend on. An error-free plan is no guarantee here, since Terraform gives the provider no notice when it forces a replacement. With `deletion_protection` on, the provider stops only during the apply. Switch protection off first whenever you replace such a resource through tainting, `replace_triggered_by`, or the `-replace` option.